Making a small tweak to an artifact in Claude used to mean going back to the chat to ask for it. Anthropic addressed that step with a beta announced on November 30, 2026 and rolling out at that time to some Pro, Max, and Ultra accounts. With it, the request for a minor change is made while the user remains in the artifact. The Claude changelog lists this beta as "Ask Claude from inside an artifact."